A developer who maintains her team's internal plugins for Claude Code, Anthropic's agentic coding tool, keeps hitting the same wall. Her plugins can add things to a session, but she wants to change how Claude Code itself behaves at a lower level, and she wonders which version first made that possible.

The answer is Claude Code 2.1.287, which introduced Claude Mods. The changelog entry reads: "Added Claude Mods: plugins may now modify deeper behavior". A mod is therefore delivered through a plugin, and its purpose is to alter deeper behavior of Claude Code. Her team needs version 2.1.287 or later for this. The same release also shipped one mod from the start, a built-in one named You should know, in which a side agent flags things that the user or Claude might miss.